Verify with citations is the basic anti-hallucination strategy that makes a Claude response auditable. The prompt asks Claude to cite quotes and sources for each of the claims it makes, so a reader can check every statement against its cited support. Hallucinations are passages that are factually incorrect or inconsistent with the given context, and citations help reduce them. They do not remove them entirely, which means critical information should still be validated before a high-stakes decision.